**Can independent browser actions continue after an error?**

*Claude asked for a click and then a screenshot in one turn. The click errored. A screenshot is harmless, so my loop can still take it, right?*

No. The browser use tool requires you to stop at the first failed call, so nothing that comes later in that turn gets executed, including the screenshot. This applies to any loop you write yourself around a driver for the browser toolset, which is in beta in the Anthropic Python and TypeScript SDKs.

Stopping execution doesn't mean staying silent. Every call you skip still needs its own `tool_result`. Return the click's error result, then answer the screenshot call without running it: set `is_error` to true, include the call's `toolset_name`, and use the text `Not executed: an earlier action in this turn failed.`